A VPN developer knows her credential parser has to run before anyone is authenticated; identity cannot be checked without parsing the credential. She cannot move it or switch it off, and she asks which review gives it attention.

Within the attack-surface-analysis skill of the Claude Security plugin for Claude Code, only stage 2, the Early Reachability Audit, covers code that is used, intended and cannot be gated. Stage 1 gates what default functionality does not use, and stage 3 looks at interactions among non-default configurations. Code like her parser can only be audited, in proportion to its exposure. The audit classifies it as intended-early, meaning its function requires running before the boundary, and intended-early items head the audit-attention list. Items rank by exposure first, with pre-authentication 0-click paths at the top, then by sensitivity-property count, then by complexity measures.